A museum generates audio-guide scripts with an agent, driven by a command-line program that should exit when the work is finished. Having just let the agent keep working while exhibit lookups are pending, the developer wonders whether the exit condition needs rewriting.

It does not. The rule for leaving the stream loop on an idle event, called the idle-break gate, is the same in a Claude Managed Agents session created with async tools as in one without them. When `session.status_idle` arrives at `requires_action`, the client keeps reading. At any other idle, it stops.

What async tools change is when calls get answered: the client acts on each tool-use event as it arrives, because an idle might never come for a waiting call. A stream that ends is not an exit signal either. The client reconnects and reads the history for missed events.